**We track our site in both GA4 and Microsoft Clarity. How does the Microsoft Clarity Skills - Automations.app plugin handle putting the two side by side?**

That task goes to clarity-ga4-comparison, one of the 14 skills in Automations.app's plugin in the Claude marketplace. The skill works on separate, sanitized aggregates, one set from GA4 and one from Clarity, and compares them. The listing names four things that it avoids conflating during the comparison: sessions, attribution, coverage and conversion metrics. A session figure or a conversion metric from GA4 is therefore not assumed to be the same thing as its counterpart from Clarity.